On the DRACO research benchmark, a single Claude Opus 5.5 agent without time prompts made about twice as many Claude API requests, and the team about a third more. Each request carried extra delay from an internal Anthropic safety check that is absent for customers, so the measured DRACO time savings are probably a little overstated. Duration also depended on the harness's search, fetch and sandbox tools, whose speed differs from any developer's own. That tool dependence is why the elapsed-time clock's results are given as ratios between configurations instead of minutes.